A librarian who codes on the side has built a catalog search that shows matches in a panel inside the chat. She would like the panel to display the search term Claude used above the results, so she needs both what went into the tool and what came out.

The `App` class from `@modelcontextprotocol/ext-apps`, as the `build-mcp-app` skill describes it, has a separate handler for each. Both run from host to widget, the widget being the interactive page an MCP app serves into an iframe. Assigning `app.ontoolinput = fn` receives the tool's input arguments, meaning what Claude passed. Assigning `app.ontoolresult = fn` receives the tool's return value. Her search term arrives through `ontoolinput` and the matching books through `ontoolresult`. She sets both handlers before calling `await app.connect()`.